# Web Host App or Mobile Wrapper: What Differs in Zoom Virtual Agent

A Zoom Virtual Agent integration can sit in a web app or a mobile app. The virtual-agent skill in the Zoom plugin for Claude (repository anthropics/knowledge-work-plugins) describes one architecture for both and marks where mobile adds work.

**What the two share.** The core path is identical. The host app, web or mobile, leads to the Zoom Campaign SDK (`zcc-sdk.js`); the SDK leads to campaign or entry routing; routing leads to bot conversation state. The skill also gives one list of events for the host app to react to: `open`, `close`, `engagement_started` and `engagement_ended`.

**What mobile adds.** The architecture includes an optional native bridge for Android/iOS. In the lifecycle, a step addressed to mobile wrappers has the app forward bridge events, and the skill lists them as `support_handoff`, exit and URL commands.

**The other optional layer.** Backend automation is also optional. It uses OAuth together with REST knowledge base (KB) APIs, and it sits last in the architecture, after the native bridge.

| Element | Status in the skill |
|---|---|
| Zoom Campaign SDK, routing, conversation state | Core path for web or mobile host apps |
| Reacting to `open`, `close`, `engagement_started`, `engagement_ended` | Lifecycle step 5 |
| Native bridge (Android/iOS) | Optional layer |
| Forwarding `support_handoff`, exit, URL commands | Lifecycle step 6, for mobile wrappers |
| Backend automation (OAuth + REST KB APIs) | Optional layer |

A team planning an Android wrapper therefore has two event lists to cover, the four host-app events and the bridge events.